A support engineer named Diego is reading through a log file full of JSON records and identifiers from his company's admin scripts. Some belong to people and some to invitations, and he needs to pick out the identifier to use for looking up an invitation.

The example response of the Claude API's Get Invite endpoint, `GET /v1/organizations/invites/{invite_id}`, shows what an invite looks like. The object's `type` is `"invite"`, and its `id` begins with `invite_`:

```json
{
  "id": "invite_015gWxCN9Hfg2QhZwTK7Mdeu",
  "type": "invite"
}
```

This excerpt keeps two fields of the full response. In the same example, the user identifier under `created_by` begins with `user_` instead. Diego looks for records whose `type` is `"invite"` and passes their `id` as the `invite_id` path parameter.